**Isn't the JSON from `claude plugin eval` just totals for pass/fail gating? I figured I'd have to scrape the HTML to get grader explanations.**

There's no need to scrape. A gating script typically reads a handful of fields such as `partial`, `aggregates.overallScore` and `aggregates.casesPassed`, but the JSON result that Claude Code writes holds more. It also contains the suite configuration, the definition of every grader (the pass/fail checks applied to Claude's output), and grader results for each run, complete with explanations and evidence. You get this document as `aggregate-result.json` or through `--json`. Since newer Claude Code versions can add fields, have your parser skip the ones it doesn't know.